**Incident review: a TTL change that made every Claude Opus 5.6 call fail**

*Summary.* A research assistant built on the Claude Messages API began receiving 400 errors after a one-line prompt caching change. Prompt caching reuses a stored prompt prefix, and each stored entry has a lifetime, or TTL.

*The change.* Users often paused longer than the 5-minute default, so an engineer set a 1-hour TTL on automatic caching, the mode enabled by a top-level field:

```json
{ "cache_control": { "type": "ephemeral", "ttl": "1h" } }
```

*Cause.* An old helper still attached an explicit `"cache_control": {"type": "ephemeral"}` marker to the final content block. While both settings used 5 minutes, the API treated automatic caching as a no-op and nobody noticed the overlap. An explicit marker on the last block whose TTL differs from the top-level TTL is rejected with a 400.

*Fix.* The helper was deleted, which left the top-level field in charge of the last block.

*Related risks.*

- The automatic breakpoint uses one of a request's 4 breakpoint slots. Four block-level markers plus the top-level field also return a 400.
- One condition raises no error at all. When the last block cannot be a breakpoint target, the system moves backward to the closest eligible block, and it skips caching if none exists. An alert on error rates will not reveal this.

*Cost impact.* Cache writes rose from 1.25 times to 2 times the base input token price, which on Claude Opus 5.6 means $5 to $8 per million tokens. These multipliers apply together with other pricing modifiers, including the Batch API discount, long context pricing and data residency, so the revised forecast keeps whichever of them applies.